On Monday morning, a supervising partner at a small litigation practice is unsure which of his firm's forty open files needs attention first, and he worries about a deadline slipping past. Among the legal artifacts, the editable ready-made templates that Anthropic describes on its Claude for legal teams page, one shows each open matter and its next steps. He supplies two things: his matter list and the recent activity on those matters. Claude then sorts every matter by stage and names the next step for each one. It also flags three kinds of time-sensitive items: hearings, limitation dates, and offers that are about to run out. He can ask Claude to tailor the artifact, and he can add his own data and plugins to it.